Two team leads at a software company send requests the same morning. Support wants Claude to look up past tickets, and QA wants Claude to file new ones. Chidi, who owns the Claude Enterprise rollout, is tempted to treat them as one request for the tracker.

They are different levels of connector access, a connector being Claude's link to another application. Support needs read access, the lower-risk level, which lets Claude see the system: fetch a doc, search the tracker, read a dashboard. QA needs write access, which lets Claude change it: file a ticket, edit a page, create an entry. With write access Claude acts as the member and can change or overwrite information in the tracker, so it carries more risk. Chidi can meet Support's need read-only and consider QA's request separately, with a different level of sign-off.